Thinking titles, requested with the `display` value `"titles"` on the Claude API, let an app show what Claude is working on. In a stream, every `thinking_delta` event that has text carries one thinking title. Titles are the replacement for summaries on Claude Opus 5.6 and Claude Sonnet 5.6 when progress has to be visible, because those two models send a thinking block's summary only after its reasoning is over.